To compare how a security setting is configured now with how Anthropic suggests configuring it, a Claude Enterprise Owner can look at two values on a security control. The current value is shown for each control, while the recommended value is shown where one configuration is clearly better. Both appear in Security Center, the page where the organization's security settings are reviewed.